On `beta/messages/create`, `fallbacks` is the request field that tells the Claude API to retry a refused request on another model. This beta feature is called server-side fallback. The field holds either the string `"default"` or a list of named models, and it's sent together with the beta header `server-side-fallback-2026-07-01`. Sending the header with no `fallbacks` field leaves the request's behavior unchanged. One event sets off the retry: a refusal from a safety classifier.

```json
{ "fallbacks": "default" }
```